Fatima's Rust server, which Claude for Desktop launches to search a library catalogue, has grown to thousands of lines. Its diagnostics are scattered one-off print statements, and she wants proper logging without risking the connection.

The best practice for a Model Context Protocol (MCP) server in Rust has two parts. First, use a logging library that writes to stderr or to files, such as `tracing` or `log`. Second, configure the logging framework so that it avoids standard output (stdout).

The second step matters because her server is STDIO-based: it exchanges JSON-RPC messages over standard input and output, and writing anything else to stdout corrupts those messages and breaks the server. Fatima therefore adopts one of the two libraries, points its output at stderr or a log file, and confirms that no `println!()` or `print!()` call remains. Only HTTP-based MCP servers can safely log to stdout.